**We use the MCP connector. Can I add it to the request in Anthropic's reference async tool loop and leave the rest alone?**

No, the loop needs more handling first. The reference Python loop for async tools on the Claude Messages API covers the basic flow: slow custom tools answered with a `"running"` result, quick tools, the `wait` tool, and Claude ending its turn. It omits the cases that arise when a request includes server tools, the MCP connector or programmatic tool calling.

One example is a last response with a server tool call or MCP connector call that has no result, which has its own rules when you end a running call early. Add those cases for whichever features you use. The programs in the tutorial "Build an async tool loop" omit them too.